**Briefing: how Code w/ Claude 2026 Tokyo was organized**

Code w/ Claude 2026 Tokyo sorted its sessions into three groups: talks on a Founder stage, talks on a Builder stage, and workshops. Agenda entries for sessions carried a label naming the group, and all times were given in Japan Standard Time (JST).

**Demos and office hours.** Two activities ran all day alongside the scheduled sessions, each with its own rule for taking part. Attendees could drop by a demo between sessions. Office hours were different, because they required signing up in advance.

**Language.** English was the primary language of the sessions. Some were presented in Japanese, and the agenda marked those; one example is "How to integrate Claude into your daily life", given on the Builder stage by Yuta Hayashi of Determinant, Inc. Live simultaneous interpretation was available throughout the event in both directions, from English into Japanese and from Japanese into English. Office hours were held in English.

**After the event.** Recordings were made at Code w/ Claude 2026 Tokyo, and they are available to replay. They cover keynotes, demos and conversations with the teams behind Claude.